`inferenceGatewayAutoModeServerChecks`, the **Server-side Auto mode checks** key of Claude Desktop on third-party (3P) with an LLM gateway, is deprecated in favor of the **Allow Auto mode** setting. The deprecated key sends session details, such as rules, folder paths and a user name, so that the provider checks risky actions. An administrator who wants to keep those session details from the provider in Code should turn **Allow Auto mode** off.